**Managing RelativityOne group membership from Claude**

Putting a RelativityOne user into a group, or taking one out, maps to the tools `relone_add_user_to_group` and `relone_remove_user_from_group`. For viewing users and groups, there are `relone_list_users` and `relone_list_groups`, together with `relone_list_user_groups` and `relone_list_group_users`. These six user and group tools are provided by Relativity, a plugin in the Claude marketplace that works with RelativityOne.